**Avoiding Anthropic-managed storage while switching EFS buckets**

New Sealed Safety Data can end up in Anthropic-managed storage if you detach a workspace's current bucket before attaching its replacement. In the Enterprise Frontier Safeguards (EFS) beta, leave the old customer-owned bucket attached while you register and activate the new one through the Admin API. The move itself is an attach request that carries the replacement's ID. When Transcripts and Safety Cases were going to the old bucket too, that one request should also give the replacement's ID to `transcripts_storage`.